**Pairing conversation: reading Managed Agents output in `ant`**

*Mira is following a session (beta) with the Anthropic CLI, `ant`, while Tomas looks on.*

**Mira:** I want to watch this `stream` command's events while they come in. Which output flags do I add?

**Tomas:** Pass `--format yaml` and leave out `-r`. That combination shows a live stream's events as they arrive. It's for watching, though. A script should read a stream as `jsonl`.

**Mira:** What is `-r` for, then?

**Tomas:** It's short for `--raw-output` and follows jq semantics: when the transformed result is a string, it prints without quotes. You pair it with `--transform` to capture one scalar value, like this:

```sh
AGENT_ID=$(ant beta:agents create --name "My Agent" --model '{id: claude-sonnet-5-6}' \
  --transform id -r)
```

**Mira:** And `id` there is a jq filter?

**Tomas:** It's a GJSON path. `--transform` applies the path to the response, so `id` selects that one field and `'{id,name,model}'` builds a smaller object.

**Mira:** On a list, does the path start at the outer page?

**Tomas:** Normally it runs once for each item. This prints a trimmed object per agent:

```sh
ant beta:agents list --transform '{id,name,model}' --format jsonl
```

The exception is `--format raw`. With that format the path applies to the whole page.

**Mira:** Could I drop `--format` when I run that by hand?

**Tomas:** At a terminal the list would open the interactive `explore` view, which ignores `--transform` on lists. Give it `--format json` if you want the path honored.